Trying to learn who is occupying each machine, Anil finds an email address for most of them. For one, the dashboard shows nothing and the log reads only `locked_account=yes`.

His machines are runners in a Claude Code self-hosted environment (public beta on Team and Enterprise plans), which runs cloud sessions inside his network. The owner holding a runner appears in the `claude_code_self_hosted_runner_locked_account` metric and in the `locked_account` field of the `[runner:health]` log line. Both show the owner's email only after the runner has been issued a session token carrying an `act.email` claim. Sessions of a Claude Tag agent never carry that claim.

Without the claim, the runner emits no `locked_account` series and logs `locked_account=yes`. Anil can conclude that this runner is locked, but these signals don't identify the owner.